**I want a $500 cap on my Claude Managed Agents session, so I set `max_list_cost.amount` to `"500"`. That's dollars, right? And why the quotes?**

No, that value caps the session at $5. In a Claude Managed Agents (beta) session budget, `max_list_cost.amount` counts US cents and must be a whole number. `"125"` therefore means $1.25 USD and `"500"` means $5. For a $500 cap you need `"50000"`:

```json
{"type": "limit", "max_list_cost": {"amount": "50000", "currency": "USD"}}
```

The quotes are deliberate. The API accepts the amount as a string instead of a number so that floating-point rounding never gets applied to it. If your code works in dollars, convert to whole cents and send the result as a string.